**`ExitWorktree` and worktree-isolated subagents in Claude Code 2.1.326**

`ExitWorktree`, in Anthropic's Claude Code, refuses since version 2.1.326 to remove a worktree while a background subagent or shell command may still be running in it. The exception is when Claude passes `discard_changes`. Worktrees were the subject of another change in that version: subagents isolated in a worktree refuse, in any repository, some git commands in Bash that can rewrite branches shared with the user's checkout. Sessions are not affected by this git restriction.